Yuki joined a new company last week and copied her favorite Claude Code plugin folder into `~/.claude/skills/`. It doesn't load, and no message explains why. She wonders whether a company policy is responsible but doesn't know how to find out.

The check is the `/status` command, run inside a Claude Code session:

```text
/status
```

If the `Setting sources` line lists `Enterprise managed settings`, Yuki should ask her administrator whether one of three settings applies to her: `strictPluginOnlyCustomization`, `strictKnownMarketplaces`, or `blockedMarketplaces`. Each can make Claude Code skip plugin folders in `~/.claude/skills/` or a project's `.claude/skills/` without showing an error.

If none applies, the cause lies elsewhere. For a plugin kept in a repository, the other candidates are launching from a subdirectory, a desktop-app session in a worktree, or a folder that hasn't been trusted yet.